How stable an MCP pagination cursor stays, and whether paged results reflect a consistent snapshot, are questions that the removal of sessions leaves unaddressed. The removal changes one thing about cursors: the old warning against persisting them across sessions is dropped, since no sessions remain. That edit to the Model Context Protocol spec comes from SEP-2567, "Sessionless MCP via Explicit State Handles", created 2026-03-11.